**`gen_ai.usage.input_tokens`: two overcounting traps**

`gen_ai.usage.input_tokens` on a Claude OpenTelemetry span already includes the tokens read from the prompt cache and the tokens written to it. Adding the cache attributes on top counts those tokens twice. The second trap is delivery: a span can arrive more than once, for example when a delivery is retried. Where the observability platform doesn't remove duplicates, treat the trace ID and span ID as the span's identity and count each span a single time.